User profiles and the Platform Zero Data Retention terms are independent in one direction on Claude Platform. A company can create user profiles for its customers ("end customers") and send the profile IDs on Claude requests without accepting those terms. Accepting the terms doesn't bring the profiles under zero data retention (ZDR), though. When an eligible end customer's requests get ZDR, the user profile for that end customer still isn't covered. Having a user profile also doesn't make an end customer eligible for ZDR.